The end-customer application path for zero data retention (ZDR) on Claude Platform serves vendors whose customers apply to Anthropic directly. Vendors that check and mark end customers themselves follow the eligibility-checking process instead. Vendors whose end users can't direct or prompt the model, and vendors on a cloud platform, read Anthropic's guidance for those cases first. An end customer that also wants Enterprise Frontier Safeguards still uses this path for ZDR and goes through separate onboarding for Enterprise Frontier Safeguards.